**Q: I opened the ticket-analyzer agent in Anthropic's create-cowork-plugin template and its description has these little dialogues in it. What are they doing there?**

They show when the agent should be used. The `description` field of the example `ticket-analyzer` agent embeds two `<example>` blocks. Each has a `Context:` line, a `user:` message, an `assistant:` reply, and a `<commentary>` that explains why the agent fits. The first covers triage:

```markdown
<example>
Context: User is preparing for sprint planning
user: "Help me triage these new tickets"
assistant: "I'll use the ticket-analyzer agent to review and categorize the tickets."
<commentary>
Ticket triage requires systematic analysis across multiple dimensions, making the agent appropriate.
</commentary>
</example>
```

In the second, a user with a large backlog asks "Prioritize my backlog for next sprint", and the commentary calls backlog prioritization "a multi-step autonomous task well-suited for the agent."